To keep an argument containing spaces in one piece when you point Claude Code at a corporate launcher script, wrap it in double quotes. Single quotes don't group anything, and `'a b'` splits into two tokens at the whitespace. The value is read as a list of arguments: usually just an absolute path such as `/opt/corp/launcher`, optionally with the launcher's own arguments after it. One format serves both `CLAUDE_CODE_PROCESS_WRAPPER`, which needs v2.1.208 or later and is ignored on Windows, and the `processWrapper` setting, which needs v2.1.210 or later.